**Can one history request return two event types?**

*Building a small report of tool calls plus their results for a Managed Agents session. One list request per type, or can I ask for both together? Python.*

One request handles both. The event-history call in Claude Managed Agents (beta) takes a `types` filter, which is a list of event type strings, and returns only events that match them:

```python
events = client.beta.sessions.events.list(
    session.id,
    types=["agent.tool_use", "agent.tool_result"],
)
for event in events.data:
    print(f"[{event.type}] {event.processed_at}")
```

With `client` as your SDK client and `session` as the session in question, this gives back `agent.tool_use` and `agent.tool_result` events and nothing else. Leave `types` off and the same method retrieves the session's full history.